**Q: How do the specialists hand their work back to the lead agent, and how do I get predictable structure rather than free-form text?**

In the Claude Cookbook multiagent recipe for Claude Managed Agents, each specialist subagent reports to the coordinator, the agent that leads the team, via `send_to_parent`. The structure comes from the specialist's system prompt, which spells out the JSON shape to return. The case-study picker's prompt ends with this line:

```
Return via send_to_parent: {"picks": [{"file": ..., "customer": ..., "why_relevant": ...}, ...]}
```

Every role has its own shape. The pricing modeler, for instance, is told to return `{"options": [{"name": ..., "structure": ..., "year_one_total": ...}, ...]}`. The `multiagent` config that sets up the team is part of the Managed Agents beta.